`ccr_session_updated` is a Compliance API activity type, listed by `GET /v1/compliance/activities`, that records an update to a Claude Code session's settings. `session_id` identifies the session, for example "cse_01HX...". The optional `updated_fields` array of strings gives the names of the fields included in the update, with "add_tags" and "remove_tags" as examples.